A crossword-publishing studio stores its print vendor's API key as a vault credential of type `environment_variable`, meant for the agent that submits finished puzzle books. On the team's freshly installed server, that credential isn't accepted.

The cause is a default. A self-hosted Claude Managed Agents server accepts `environment_variable` vault credentials only when `egress.gateway_enabled` is `true`, and the setting starts out `false`. The same switch makes the server work with the egress gateway, the proxy that sandboxes use to reach public hosts and that can place a credential's value in a request header.

Set `egress.gateway_enabled: true` in the settings file: `compose.config.yaml` for Docker Compose, or the `server.config` value of the server Helm chart on Kubernetes. Its environment variable is `CMA_EGRESS__GATEWAY_ENABLED`. Enabling it also makes `egress.gateway_key_file`, `egress.ca_cert_file` and `egress.gateway_proxy_address` required. Restart the server afterward and confirm that it started.